A newcomer who is given access to the Security posture page in claude.ai today can read a comment that a colleague saved last month, provided the page displays it to an Owner. Neither the author nor the date of saving limits what the newcomer reads, because the page shows comments without regard to role. This holds for both custom role settings that open the page to non-Owners: **Can view** and **Can manage**.